Call length is one of the limits that an MCP server must fit when it's reached through a Claude Enterprise MCP tunnel. A tool call can run for up to 240 seconds. This figure falls under the size and timeout limits for connectors. A tool that finishes in 200 seconds is within the allowance, and a tool that needs 300 seconds in a single call is beyond it.